`subagent-templates.md` is a reference file in the claude-automation-recommender skill, which belongs to the claude-code-setup plugin in Anthropic's claude-plugins-official GitHub repository. The file covers subagent recommendations for Claude Code projects. It defines subagents as "specialized Claude instances that run in parallel, each with their own context window and tool access," and it calls them ideal for focused reviews, analysis or generation tasks.